Rate limiting in the Claude Enterprise Spend Limits API is a single allowance of 60 requests per minute for each organization. All eight endpoints draw on it, both the four for spend limits and the four for spend limit increase requests, so no endpoint has a separate quota. A request that goes over the limit gets a 429 Too Many Requests response.